A setup wizard for a small IT-administration app has a single field labelled "paste your key". It works for most customers, but one runs Claude through AWS and has nothing suitable to paste, and another cannot open flagged messages.

Not every Claude Compliance API request authenticates with an API key, so one field is not enough. The usual credential is a Compliance Access Key (`sk-ant-api01-...`) or a Console Admin API key (`sk-ant-admin01-...`) in the `x-api-key` header. Two cases use something else:

- A flagged message read takes an access token for flagged messages in place of a key.
- Claude Models on Google Cloud (Anthropic managed) and Claude Platform on AWS use the platform's own credentials.

When these requests return a 404 with the bare message `Not found`, the wizard should ask for the right kind of credential. A failing flagged message read can also have other causes.